**Q: Which material does the customer-research skill trust most?**

Official internal sources. The customer-research skill in Anthropic's customer-support plugin ranks the places Claude searches into five tiers, and Tier 1 carries the highest confidence. Three kinds of material belong to it. One is the knowledge base, if it is connected, which holds product docs, runbooks, FAQs and policy documents. Another is cloud storage, where Claude looks for internal documents, specs, guides and past research. The third is the internal-facing product roadmap, with its feature timelines and priorities. Even a Tier 1 result isn't the end of the search, because the skill tells Claude to cross-reference across sources.